Ingrid, a mobile developer, has a code-review subagent in Claude Code whose `model` frontmatter names a model that her company has since restricted. When the review kicks off, a notice says the model `is restricted by your organization's settings` and names a replacement. She worries that her whole session has been moved.

The start of the notice settles it. When Claude Code's restricted-model notice begins with the name of a subagent, skill, or command, only that subagent, skill, or command runs on the replacement model. The session keeps its own model. Ingrid's notice opens with the reviewer's name, so her main conversation is unchanged.

To stop the notice from returning, she removes or updates the `model` value in the subagent's frontmatter.